**Finding a cancel command in the logs**

The developer of a customer support bot is investigating a complaint: a customer typed "nevermind" and claims the agent kept going. Her log viewer indexes everything by ID, and the stop command is nowhere to be found.

The bot runs on Claude Managed Agents, where a stop is sent as a `user.interrupt` event. In the current implementation, interrupt events may have empty IDs, so a lookup keyed on ID can miss them. The way to locate one is its `processed_at` timestamp, combined with the IDs of the events around it. She can list the session's events with `GET /v1/sessions/{id}/events` and read the stretch near the reported time.

One case leaves nothing to find. An interrupt sent while the session is paused at its budget cap is never persisted, so no timestamp search will turn it up.